**Claude reads the original answer and the original plan**

In a Cowork cloud session, the answer given to AskUserQuestion and the plan returned in the result of ExitPlanMode reach Claude in their original form. Substituting other content for either one through a hook is no longer possible there. Claude Code 2.1.321 made this change, and the hook type it restricts is PostToolUse.